A chip-design group wants its testbench agent to run simulations on machines inside the company network. The testbench code lives on GitHub along with skills the agent has been picking up from that repository, and the group expects both to appear as before.

Neither arrives on its own after the move. Running tools on your own machines in Claude Managed Agents (beta) means a self-hosted sandbox, served by a worker program that you operate. The `github_repository` session resource belongs to cloud environments, where Anthropic manages the mounting. In a self-hosted sandbox it is unavailable, so the group is responsible for mounting its GitHub repository.

Repository skill discovery is also given up, and it stops working after a switch. Your skills do carry over with the agent definition, but the group cannot depend on repository discovery to supply them.